Midway through a busy morning, the developer of a meeting-notes summarizer ships a change: the company glossary sent to `claude-opus-5-6` should now be remembered for an hour rather than five minutes. The first request after the change reuses the stored glossary, and the developer assumes the hour has begun.

Prompt caching on the Claude Messages API treats that read differently. The glossary entry was written with a 5-minute TTL (time to live). A request that reads such an entry restarts its 5-minute lifetime, even if the request now carries this marker:

```json
"cache_control": {"type": "ephemeral", "ttl": "1h"}
```

What restarted was the five-minute clock. To see when tokens are written for an hour, the developer can watch `ephemeral_1h_input_tokens` in the response's `usage.cache_creation` object, alongside `ephemeral_5m_input_tokens`.